**Problem Awareness**

Problem Awareness is the opening step of Delegation in Claude Academy's AI Fluency for Creative Work course, where Delegation means working out what to hand to AI. It asks you to be clear on the problem you are actually solving before you reach for an AI tool. The two other components of Delegation, Platform Awareness and Task Delegation, both follow it.